# Code review: a Compose runbook that restores the idle limit

A teammate proposed these commands for a self-hosted Claude Managed Agents stack on Docker Compose. The goal is to turn idle cleanup (deletion of `/workspace` files from long-idle sessions) back on after a rollback. The stack uses `docker-compose.egress.yml` as an extra Compose file and has a custom project name.

```bash
export COMPOSE_FILE=docker-compose.egress.yml
docker compose up --build -d
```

**Comment 1: clear the Anthropic variables.** If `ANTHROPIC_BASE_URL`, `ANTHROPIC_API_KEY` or `ANTHROPIC_AUTH_TOKEN` is set in the terminal, Compose hands the value to the server, and the server uses it for model calls. Unset all three first.

**Comment 2: `COMPOSE_FILE` is incomplete.** It must name every file, and that includes `docker-compose.yml` and any `docker-compose.override.yml`. The custom project name also needs exporting as `COMPOSE_PROJECT_NAME`.

**Comment 3: nothing changes the limit.** The runbook needs a step that edits the running release's `.env`. Set `CMA_SANDBOX_WORKSPACE_KEEP` to the value recorded before the rollback, or remove the line if it was added for the rollback.

**Comment 4: the final command interrupts work.** `docker compose up --build -d` stops running sandboxes, so wait until no session is running.

The revised version uses `my-stack` as a placeholder for the project name:

```bash
unset ANTHROPIC_BASE_URL ANTHROPIC_API_KEY ANTHROPIC_AUTH_TOKEN
export COMPOSE_FILE=docker-compose.yml:docker-compose.egress.yml
export COMPOSE_PROJECT_NAME=my-stack
# Copy any /workspace files you want to keep.
# Edit CMA_SANDBOX_WORKSPACE_KEEP in the running release's .env.
# Wait until no session is running, then in that release's Compose directory:
docker compose up --build -d
```